**Q: What has to be in the headers of a raw HTTP call to list Claude Enterprise users? And will any Enterprise admin key do?**

Two headers are needed in a cURL request to the Admin API: `x-api-key`, which carries your key, and `anthropic-version`, which names the API version. In this example, `ANTHROPIC_API_KEY` holds the key and `API_VERSION` is a shell variable that you set to the version you use:

```bash
curl https://api.anthropic.com/v1/organizations/users \
  -H "x-api-key: $ANTHROPIC_API_KEY" \
  -H "anthropic-version: $API_VERSION"
```

Not just any key works. For a Claude Enterprise (claude.ai) organization, the user management endpoints require an Enterprise Admin API key, and its scope (the permission attached to the key) must match the request. Listing members, for example, is covered by `read:members`. The SDK and the `ant` CLI send both headers for you.